**URL-based `client_id` in MCP authorization: why it gets rejected**

A URL-based `client_id` identifies a Model Context Protocol (MCP) client by the address of its client metadata document. For the authorization server to accept it, the server must be able to fetch that URL from its own network. Some authorization servers also keep a list of trusted client domains, and where such a list exists it must include the URL's host. Check both conditions when the client ID is rejected.